Nobody at the public aquarium can yet say what the new tank-monitoring agent will end up doing. Reading sensor logs is certain, while adjusting feeders, messaging keepers and charting salinity are possibilities. The developer, working on the Claude API, wonders which tools to build on day one.

The rule of thumb is to start with bash for breadth. A bash tool lets Claude perform almost any action, which suits an unsettled task list. Individual actions are then promoted to dedicated tools, with typed arguments, when the harness (the code that handles Claude's tool calls) needs to do one of four things:

- **gate**: messages to keepers wait for confirmation;
- **render**: a salinity chart gets custom UI;
- **audit**: feeder changes are logged by tank and amount;
- **parallelize**: read-only log searches are marked parallel-safe.

Actions with none of these needs stay in bash.